Reviewing a change request, Henrik sees that a team wants Claude Desktop on 3P to use the browser whenever native Microsoft sign-in fails for their Amazon Bedrock proxy. He asks two questions before approving: does it request new permissions, and what does it save on the laptop?

The change is `"browserFallback": true` in `inferenceIdpOidc` (it also works in `inferenceGatewayOidc`, and needs Claude Desktop 19.28495.1 or later). The browser sign-in can ask for the `offline_access` scope, which the OS identity broker, the operating system's built-in Microsoft sign-in component, never requests. If the tenant requires consent for that scope, Henrik must grant it.

Storage changes too. After a fallback, the app keeps any refresh token that Entra ID returns. An organization that allows only the broker to hold refresh tokens should leave the fallback off.